**Removing manual entry and repetitive updates in Smartsheet**

Manual data entry and repetitive updates are the two chores that one Claude marketplace listing says its integration does away with. The stated aim is a division of labor in which the user concentrates on decisions and Claude takes care of the details, using "AI that understands your Smartsheet data and can act on it." That claim comes from the marketplace page for the Smartsheet connector for Claude.